When a file that Claude edited earlier in a Claude Agent SDK session later changes on disk, Claude Code adds text to the conversation saying so; this is the file-changed note. When several turns pass without Claude touching the task list, and provided the session has the task-tracking tools, Claude Code adds a prompt to update it; this is the task list nudge. Both belong to the system reminders, the messages Claude Code sends in the conversation alongside your code's prompts.